A reviewer examining a teammate's network-only sandbox on macOS wonders whether a blocked command could simply ask another program on the machine to make the connection for it.

With `default: "allow"`, a macOS-only setting of Anthropic Sandbox Runtime (srt) that needs `network.default: "deny"`, the sandbox restricts the network and also the ways a command could get another program to use it: Apple Events, Launch Services, launchd jobs, Mach services, mounts, signals, raw packets, Unix sockets and typing into the terminal. Everything else is allowed.

Two conditions change that picture. If `filesystem.default` is `"deny"`, srt keeps the full sandbox. And a command wrapped with filesystem lists or credential env rules of its own keeps the default profile. The reviewer should check both before assuming which rules a given command runs under.